The location of Sealed Safety Data is the main thing that tells two Anthropic data arrangements apart. When it is written to customer-owned storage, the arrangement is Zero Data Retention (ZDR), and its name is Enterprise Frontier Safeguards (EFS), a beta offering. When the workspace remains on Anthropic-managed storage, the arrangement is Enterprise Data Controls. That second arrangement still lets a Claude Platform organization switch Anthropic Human Review off and supply a customer-managed key, both of which add control over its data.